Someone who needs a local professional in France and wants to look for one through Claude can use a plugin made for that task. The Claude marketplace lists it under the name pagesjaunes. Its listing page carries an "Add to Claude" button, which opens in a new tab and is how users add the plugin. France is the country it covers, and the professionals it finds are local ones.